A fitness studio's support lead hands a developer two documents, a brand handbook and a policy sheet for front-desk staff. The developer's chatbot prompt already has class descriptions and sample chats, but none of these rules.

A customer support prompt for Claude should include important instructions outlining dos and don'ts for interacting with customers. Anthropic notes that these might draw from brand guardrails or support policies, so both documents are suitable material. Its Acme Insurance guide keeps the rules as a numbered list in a Python string called `ADDITIONAL_GUARDRAILS`. A studio version might read:

```python
ADDITIONAL_GUARDRAILS = """Please adhere to the following guardrails:
1. Only provide information about classes listed in our schedule.
2. Do not promise free trial extensions.
3. Do not mention other gyms.
"""
```

This string is then joined with the static product information and sample interactions. As a separate piece, it can be adjusted quickly during debugging.